**Worked example: a hypothetical Smith household**

This invented case follows the rules of the estate-and-tax-brief skill in Anthropic's Claude for Financial Advisors plugin. The estate plan says that the household's brokerage account should be "held in the Smith Family Trust."

Claude begins by finding the household's accounts, as the plugin's `partials/rules/account-only-systems.md` rule directs, because a custodian such as Schwab knows accounts and not households. For each account the custodian gives the titling (individual, joint, IRA/Roth, or trust and which trust), the owners and their roles, and any named beneficiaries it reports.

Suppose the custodian shows the brokerage account titled individually and an IRA that still lists an ex-spouse. The Step 5 comparison asks two questions of every account and position: whether the titling matches the plan, and whether the beneficiary does. The brokerage account fails the titling question, and the IRA, if the plan intends someone else to inherit, fails the beneficiary question. A minor named directly with no trust or UTMA wrapper, or no beneficiary on file where one is expected, would also be a beneficiary mismatch.

Now suppose iCapital, an alts platform, reports a fund position without an account number. The skill matches it to a custodian account through the same fund in the custodian's positions and the same owners. Claude does not assume that the position shares the titling of the liquid book, since alternative investments are often held in a different entity or trust.

If iCapital shows that position in a trust while the custodian shows the matched account as individual, two systems contradict each other about what is on file. The skill calls this a material conflict and tells Claude to stop and raise it with the advisor as a blocking question, without silently picking one record or footnoting the difference.